**I'm writing our team's onboarding notes for the Anthropic Terraform provider. What order of preference should I give for Claude API credentials?**

Organize the notes by where Terraform runs:

1. **Pipelines** use a Workload Identity Federation profile, and the `ANTHROPIC_PROFILE` environment variable selects it.
2. **People at a terminal** sign in with the `ant` CLI by running `ant auth login`.
3. **An API key** is the fallback, for cases where neither of those options works.

Add one firm rule: no key or token goes inside the `provider "anthropic"` block. A saved Terraform plan would hold the secret. On the Claude API the block does need `organization_id`, passed through a declared variable:

```hcl
provider "anthropic" {
  organization_id = var.organization_id
}
```

Mention too that the provider is in beta, so breaking changes are expected.